**Why the Grafana UI refuses to edit an API-created alert rule**

An alert rule or other resource made through Grafana's provisioning API is marked as provisioned, and the UI then blocks edits to it. The reference in the grafana-api skill (Anthropic's `grafana` plugin for @claude) calls this behavior provenance. If people are meant to adjust the resource in the UI later, the provisioning `POST` or `PUT` that writes it has to carry the header `X-Disable-Provenance: true`.

```
PUT /api/v1/provisioning/alert-rules/{uid}
X-Disable-Provenance: true
```